**Scope of `gatewayInternalNetworks`**

`gatewayInternalNetworks`, the setting that lets `/login` accept a cloud gateway on an organization's public IPv4 blocks, is managed-only and needs Claude Code v2.1.268 or later. Claude Code reads it solely from a source on the machine: `managed-settings.json`, the macOS plist, the Windows HKLM registry, or a policy helper. The key is ignored when it appears in the Windows HKCU registry or in server-managed settings.